**`linked_billing_required`: first confirm that a customer is being billed**

On seeing `403 linked_billing_required` in Claude Platform OAuth linked billing (beta), begin by checking who pays for the request. It bills a customer only if it sets `bill_to: "user_profile"` in `billing_policy` or uses a customer's access token, and a request that does neither triggers the error. The underlying reason is that Anthropic has limited your organization to billing customers, so it can't pay for Claude API requests itself. Resending the request billed to your own organization therefore fails too. Requests that send `billing_policy` need the beta header `user-profiles-billing-2026-10-01`.